# How to create your first Agent Skill

These steps produce the smallest skill that the Agent Skills format accepts. The example is a skill for reviewing code.

1. **Create a directory.** A skill is a directory, and its name matters, because the `name` field you write later must match it. Call this one `code-review`.

2. **Add `SKILL.md`.** This is the only file the directory has to contain. The `scripts/`, `references/` and `assets/` directories, for executable code, documentation, and templates or resources respectively, are optional and can wait until you need them.

3. **Start the file with YAML frontmatter.** `SKILL.md` must consist of frontmatter followed by Markdown content. The minimal template puts two fields between `---` lines:

```markdown
---
name: skill-name
description: A description of what this skill does and when to use it.
---
```

4. **Fill in `name`.** Replace `skill-name` with `code-review`. A name runs from 1 to 64 characters and uses only lowercase letters (`a-z`), digits (`0-9`) and hyphens. A hyphen cannot be the first or last character, and two hyphens cannot sit next to each other.

5. **Fill in `description`.** It cannot be empty, and the upper limit is 1024 characters. Cover two things: what the skill does and when to use it. Include specific keywords, since they help agents recognize the tasks for which the skill is relevant.

6. **Write the instructions.** They go below the closing `---` line as ordinary Markdown.

Before finishing, compare the directory name with the `name` value character by character. If you rename one of them later, rename the other to keep them identical.